Kenji is a solo practitioner who registers trademarks and copyrights for small restaurants. He wants the IP tool running today and asks what he actually gets if he spends only a couple of minutes on setup.

The `ip-legal` plugin from anthropics/claude-for-legal begins with a cold-start interview, a first-run conversation in which Claude learns the user's practice. Its preamble describes a quick option of 2 minutes. That option captures his role, practice setting and jurisdiction, along with the IP areas he actually works in, drawn from trademark, patent, copyright, trade secret and OSS (open source software).

Three further settings come as working defaults rather than as Kenji's own answers: enforcement posture, approval thresholds and brand watch. His real positions on enforcement and approvals are collected in the full setup, which the preamble puts at 15 minutes.